The tool that Claude uses to finish an MCP (Model Context Protocol) server sign-in was changed in Claude Code 2.1.323 (November 12, 2026) so that it asks you to confirm. The confirmation applies even in bypass and auto modes. Some setups have nobody available to ask, with `dontAsk` mode as one example, and in those cases you should use the `/mcp` command.